For months, a city library's cataloging tool has decided who may do what through a permission service that its platform team wrote. That service sits behind the library's self-hosted Claude Managed Agents server. Now the librarians want to hand book-cover scans to an agent, and the team is listing what must change before launch.

The feature that fits is the Files API: a client uploads an image or a document once and shows it to an agent by its ID. On a self-hosted server it is in preview, stays off until a file store is provided, and needs the `self-hosted-files-2026-12-09` beta on requests.

Because the deployment uses its own authorization service, one more step applies. That service needs rules for the `file:` actions, such as `file:get` and `file:attach`. Those two are examples, so the team should cover the `file:` actions as a group when writing rules.